A `529` error on a list request means that a self-hosted Claude Managed Agents server timed the request out under load. The server holds such a request for up to 60 seconds before returning the error. The response's `retry-after-ms` header gives the time to wait before retrying. Two changes reduce the load: requesting smaller pages and sending fewer requests at once.